An engineer at a wind farm wants Claude to read tiny axis labels in a turbine-monitoring application and to know where the mouse pointer sits. She has started hand-building image payloads and sentences like "The pointer is near the top left."

The computer toolset, in beta in the Claude Python and TypeScript SDKs, makes that unnecessary, because the SDK builds the `tool_result` from what her driver (the desktop-operating code she writes) returns. Both `screenshot` and `zoom` return a `BetaScreenshotResult`, which reaches Claude as one image block. For the pointer, `cursor_position` returns a `BetaComputerCursorPositionResult`, and Claude reads it in the form `X={x},Y={y}`. The SDK never resizes an image, so the driver scales screenshots and `zoom` images itself.

```typescript
// Inside the driver class; display is her own desktop object.
protected override async cursor_position(
  ctx: BetaToolsetCallContext,
  input: BetaComputerCursorPositionInput
): Promise<BetaComputerCursorPositionResult> {
  const { x, y } = await this.display.cursor();
  return { x, y };
}
```